**Long agent turns keep missing the Claude prompt cache. How do I fix that?**

*Short turns hit fine. After a long chain of one-at-a-time tool calls, or a message with lots of images, the next request misses and nothing tells me why.*

You are probably exceeding the lookback window. Each `cache_control` breakpoint on the Claude API searches at most 20 positions backward for an earlier cache entry. A turn that adds more than 20 positions, as long sequential tool loops or many text and image blocks can, may leave the previous entry out of reach for the next request.

There are two remedies:

- Add an intermediate breakpoint about every 15 positions in long turns.
- Place the marker on a block no more than 20 positions after the previous turn's last cached block.